Kwame coordinates new hires at a hospital supply company, where much of his day goes to scheduling and messaging. He wants to know which scheduling and messaging apps an HR assistant comes with, since one of his company's offices uses Microsoft products.

The HR plugin in Anthropic's knowledge-work-plugins repository treats these as two categories. For calendar, written `~~calendar` in plugin files, the included server is Google Calendar, and Microsoft 365 is another option. For chat, written `~~chat`, the included server is Slack, and Microsoft Teams is another option.

Each `~~` name is a placeholder for whatever tool the user connects. The plugin's `.mcp.json` file pre-configures specific MCP (Model Context Protocol) servers, but any MCP server in the same category works. An office on Google Calendar and Slack matches the included servers, while the Microsoft office would use Microsoft 365 for calendar and Microsoft Teams for chat.